You may decide midway through `/install-github-app` that you don't want to continue setting up the Claude Code GitHub Action. Stopping can still leave results in the repository, such as a saved secret or a pushed branch, and the message shown at the end reports them. Claude Code completes whatever write to the repository is in progress and begins nothing further. To trigger this stop, press Esc in Claude Code.